**Cheat-sheet request for Anthropic's Go SDK: names of the options for middleware, a replacement HTTP client and debug output?**

All three live in the `option` package, `github.com/anthropics/anthropic-sdk-go/v2/option`:

- **Request middleware:** `option.WithMiddleware`
- **Replacing the default `http.Client`:** `option.WithHTTPClient`
- **Debugging:** `option.WithDebugLog(nil)`, a request option that might help while you track down a problem

Each returns a `RequestOption`, so it can be supplied to the client or to an individual request:

```go
client := anthropic.NewClient(
	option.WithHTTPClient(&http.Client{}),
	option.WithDebugLog(nil),
)
```

Anthropic's "SDK middleware" guide has the details on the middleware and HTTP client options.